API version `2026-10-21` removes old fields from several responses of Anthropic's Admin API. The affected areas are RBAC groups, group members and roles, rate limits, API keys, and Claude Enterprise Analytics reports. No error reports the removal, so code has to read the new field in each case, for example `scope` where an API key used to have `workspace_id`. Newer SDK and `ant` CLI releases send this version by default.